A recent graduate who survived brutal, tangled law school finals finds her practice multiple-choice questions more direct than expected and suspects they are too easy.

That level is deliberate. The `bar-prep-questions` skill in the law-student plugin of Anthropic's claude-for-legal GitHub repository tells Claude to pitch questions in MBE (Multistate Bar Examination) mode at bar-level difficulty. It contrasts this with law school issue-spotter difficulty, which it says is higher.

The skill's reason is what the exam rewards: "Bar questions are about knowing the black-letter rule and applying it cleanly." Claude therefore writes questions that test whether she knows the settled rule and can apply it to the facts given, weighted toward her weak subjects among those her exam tests.